**Giving unified Claude to only some members**

Order matters when a Claude Enterprise organization wants only part of its membership on the merged Chat and Cowork experience. Everyone on a built-in role receives it once it's on, so members who should wait are moved beforehand, in Organization settings > Roles, to a custom role with it off. SCIM sync of role membership can then bring people in by waves. Role limits don't yet work on mobile, where the alternative is blocking mobile access at the identity provider. The switch itself, for Owners or Primary Owners, is Chat and Cowork unified under Organization settings > Capabilities.